Customer-owned storage on Google Cloud Storage, used with the Enterprise Frontier Safeguards (EFS) beta, calls for four things that the customer creates in the customer's own cloud account: the bucket, an encryption key, custom roles, and grants to Anthropic's accounts. The key encrypts the bucket. The grants give Anthropic access to the bucket.